**I just installed Anthropic's HR plugin and noticed something called `onboarding`. What does it actually do, and when would I reach for it?**

The `onboarding` skill generates an onboarding checklist and a first-week plan for a new hire. It belongs to the HR plugin (`human-resources`) in Anthropic's GitHub repository anthropics/knowledge-work-plugins, which is designed primarily for Cowork, Anthropic's agentic desktop application, and also works in Claude Code. Its description names four situations for using it: someone has a start date coming up, you are building the pre-start task list (accounts, equipment, buddy), you are scheduling Day 1 and Week 1, or you are setting 30/60/90-day goals for a new team member.